The final pass with the held-out predictor, step 6 of the Binder Gauntlet step catalogue in Anthropic's anthropics/life-sciences repository, is one run. It puts the selected miniprotein binder designs through the structure predictor that steps 3–5 did not use. The catalogue gives a typical time of well under an hour for roughly thirty designs. That figure, like the catalogue's other times, is an order of magnitude for a first run and depends on the tool, the build, the GPU and the sequence lengths, so users are told to time their own first small batch.